**Reading a `resumption_token_unusable` response**

`resumption_token_unusable` appears in `error.details.error_code` of a 400 `invalid_request_error` when a request uses Claude Platform's Resumable Messages beta. The fix depends on which cause applies:

| Cause | Next step |
| --- | --- |
| The request is outside the token's scope | Send it again from inside the scope |
| The resumption token expired | Continue without a token |
| The API can't use the token | Continue without a token |

Continuing without a token means retrying an earlier resuming request whose token hasn't expired, starting the turn again, or asking Claude to continue in a `user` message.